The Nimbus Land plugin for Claude, which provides app hosting in Canada, includes seven tools for deployment and setup. They are `deploy_app`, `deploy_source`, `detect_source`, `create_source_upload`, `connect_repo`, `add_sqlite_database` and `add_volume`. All seven appear in the tool list of the plugin's Claude marketplace listing.